**Can I hammer one of my MCP tools with concurrent calls from the command line?**

*I built a search tool on my MCP server and want to see how it holds up under load before release. Do I need a separate benchmarking tool?*

The MCP Inspector CLI can do it. Add `--load` and it calls one tool, or a weighted mix of tools, resources and prompts, repeatedly and concurrently. In place of the normal result it prints a latency and error-rate summary.

This command keeps 20 calls in flight for 30 seconds and fails the job if p99 latency is above 250 ms:

```bash
mcp-inspector --cli <server> --method tools/call --tool-name search \
  --tool-arg query=mcp --load --load-concurrency 20 --load-duration 30 --load-max-p99 250
```

Replace `<server>` with your stdio command, server URL, or `--config`/`--server` flags. Without a global install, run the command through `npx @modelcontextprotocol/inspector`.